A developer who wants running totals for a Claude Managed Agents session can get tokens, cost, active time and server tool activity from one event. Token counts there are cumulative, the cost arrives in `list_cost` as `{amount, currency}` rounded to the nearest cent, time is given in `active_seconds`, and server tool activity appears under `server_tool_use`. If a spending cap was set on the session, a copy of its `budget` is included too. The event that bundles these fields is `session.usage`.